**Our platform team wants to check the EFS CloudFormation YAML from Anthropic's docs into git and roll it out to customers from CI. Any objection?**

Yes: that copy isn't meant for deployment. Anthropic publishes the seven-role CloudFormation template for an Enterprise Frontier Safeguards (EFS) customer-held Amazon S3 bucket so that you and your customer can read each IAM role's full policy. It is review material, and so is the published Terraform version, where `o-xxxxxxxxxx` only stands in for Anthropic's AWS organization ID. The file that your customer actually runs comes from the **Connect storage** dialog box, and it is the only one they should run. Use the published copy to study what each role may do, then have the customer set up the bucket from the dialog's file.